**Why did my `predefined_agents` list shrink after an update?**

*I sent one new agent expecting it to be appended, and the old ones vanished. Also, what does sending `null` do?*

Lists don't merge. In Claude Managed Agents (beta), an `agents.update()` that sends a `multiagent_20261001` block to an agent already holding that type merges objects level by level, but a `predefined_agents` list that you send replaces the stored list. To add an agent, send the complete list: the existing entries plus the new one.

As for `null`, a key sent that way goes back to its default, and every key nested inside it is reset as well. That differs from omitting the key, which keeps the stored value. Use omission for "leave this alone" and `null` only for "restore the defaults here and below."